**Planning our move off Claude Opus 4.7. I assume the prompts need rewriting and the API parameters can stay as they are. Correct?**

It is closer to the reverse. Claude Opus 4.8 performs well on existing Claude Opus 4.7 prompts without changes, though some behaviors, such as verbosity and tool use, may still need tuning. The setting to revisit is the effort parameter, which trades Claude's intelligence against token spend, speed and cost. Effort is likely to be more important for Claude Opus 4.8 than for any prior Opus model, so experiment with it actively when you upgrade. As for where the model stands out, its particular strengths are long-horizon agentic work, knowledge work, vision and memory tasks.